**Q: What exactly survives when I update a Claude Tag domain entry? I want to add one path and leave everything else alone.**

Everything that you omit survives, but any list that you send overwrites the stored one. An update, `POST /domains/{domain_id}` under the Bundle's URL, accepts `match`, `action`, or both, and omitted fields keep their values even when they are nested inside `match`.

If the entry already has `^/docs/` and you want `^/guides/` as well, send both patterns:

```json
{"match": {"path_patterns": ["^/docs/", "^/guides/"]}}
```

The entry's `methods`, `ports`, and `action` stay as they were. Sending only `["^/guides/"]` would drop `^/docs/`. This behavior belongs to the Claude Tag API, a beta that is limited to Claude Enterprise organizations.